**Q: What kind of problem is one AI agent working alone actually good at?**

Open-ended ones, according to Anthropic's guide "Building Effective AI Agents." In its chapter on common architecture patterns, the guide says single-agent systems excel when the path forward isn't clear from the start. A single-agent system is one AI-powered agent running in a loop: it perceives its environment, decides on next steps and acts toward a goal. That loop suits tasks where the solution can't be predetermined, because nobody knows in advance how many steps the work will take or which obstacles will appear along the way. The agent plans, acts with its tools, observes the results and adjusts its approach based on feedback.